Rafael is connecting Claude to three systems for a retailer: an in-house gateway, an AWS role and a Google Cloud identity. He tried reusing one expected destination value for all three.

Claude Tag's identity token, sent through Federated agent access, names its destination in the `aud` (audience) claim, and the value differs by destination:

- **Gateway:** the HTTPS address he registered, for example `https://gateway.example.com`. The console accepts only a bare host on the standard port and stores it in lowercase.
- **AWS:** `sts.amazonaws.com`, which every organization's tokens share.
- **Google Cloud:** the workload identity provider's full resource name, for example `//iam.googleapis.com/projects/123456789/locations/global/workloadIdentityPools/claude/providers/agents`.

Rafael configures each verifier with its own value. Since the audience says nothing about which organization sent the token, each one also checks the subject (`sub`).